By seven in the evening, a tax partner has taken calls, revised an agreement and answered a string of client emails, and none of those hours is written down. He needs them recorded in wording that he can show to clients.

The `time-entry` skill, part of the Referent plugin in the Claude marketplace, captures billable time into Referent and writes client-ready narratives, the descriptions of work that accompany each time record. It is meant for when a user wants to log time, bill hours, record what they worked on, or reconstruct a timesheet from the day's work. The partner's situation matches the last of these.

Because the plugin connects Claude to the firm's Referent workspace over MCP, with time tracking among the areas covered, he can ask Claude to reconstruct his timesheet from the day's work and have the time captured into Referent.